Read-only mode for Claude Tag fits two situations. In the first, an organization wants changes to Claude's settings to pass through its pipeline, meaning the scripts or Terraform configuration that call the Claude Tag API (beta, Claude Enterprise organizations only). In the second, the organization has noticed that edits people make by hand in claude.ai or Slack undo values the pipeline set.